**Q: Filling in a coverage spreadsheet for Claude Enterprise CMEK. Are any of these rows only partly covered: chat files, project files, Office agents, backups, posture attestations?**

Only the last one. On a Security posture attestation, your customer-managed encryption key (CMEK) encrypts the comments and not the rest of the attestation, so mark that row as partial.

The other rows are covered. Chat attachments and project attachments are encrypted with your key. Office agents are too, including Claude for Outlook. Backups and snapshots inherit the key. Give the sheet a footnote about timing, because data written before your key takes effect stays under Anthropic's key.